Claude Desktop on AWS, Google Cloud, and Microsoft Foundry became the full Desktop experience on June 22, 2026, according to Anthropic's announcement that day. Organizations that use the app through any of those three cloud platforms now get chat, Claude Cowork, and Claude Code in a single app. Until that date, the same customers had access only to Claude Cowork and Claude Code.